**Q: I opened a savings account at a bank that's already linked in Claude. I assume I relink and just tick the new account, and it gets added to the others?**

Not quite: ticking only the new one would leave the others out. In Personal Finance (beta, for Pro, Max, and Ultra plans in the US), link the bank again and share every account you want Claude to read, old and new. When Claude says the bank is already linked, choose "Switch to the new link." The new sign-in replaces the earlier one, and Claude then reads only the accounts shared this time. That same option is the one for fixing a bank. If you pick "Keep it as it is" instead, your existing link stays and nothing new is linked.